Reading the CI log again will not help the developer of a wedding seating planner. His GitHub Actions job tries to get Claude API access, and every run prints the same two words, `Authentication failed`, with no hint about which setting is wrong.

The job uses Workload Identity Federation (WIF), which exchanges GitHub's identity token for a short-lived Anthropic access token. A denied exchange returns an opaque `401` `authentication_error`, and its message is fixed. The text stays `Authentication failed` whichever check failed, so it cannot separate one cause from another.

The place to look is the authentication history page in the Claude Console, at `platform.claude.com/keys/workload-identity?tab=history`. In most cases, the entry for the attempt shows the deny reason. For example, `match_subject_prefix` appears when the token's `sub` claim, which encodes the repository and trigger, does not fit the federation rule's pattern.